To decide whether a template shape should be kept or deleted when its type is unclear, look at an empty slide from the same template. A shape that persists there is a layout placeholder: it belongs to the slide master or layout, has neutral theme colors and shows "Click to add text". It stays, with only the text swapped. An instruction box is a regular shape, brightly colored (yellow, orange), with light lettering and guidance like "Insert X here". It is removed completely, and production-formatted content is built in its place. This distinction comes from the pitch-deck skill in Anthropic's financial-services GitHub repository.